**Lookup table by task: building requests with tools in the Claude API Java SDK**

Developers usually know what they want a request to do before they know where the class lives. The table below starts from the task. "Non-beta" means the type is used with `client.messages()`, and "beta" means it is used with `client.beta().messages()`.

| Task | Classes | Import from |
|---|---|---|
| Name the model (non-beta) | `Model` | `com.anthropic.models.messages` |
| Build content blocks (non-beta) | `TextBlockParam`, `ContentBlockParam` | `com.anthropic.models.messages` |
| Mark a cached block (non-beta) | `CacheControlEphemeral` | `com.anthropic.models.messages` |
| Use the structured-message types (non-beta) | `StructuredMessage*` | `com.anthropic.models.messages` |
| Add a tool (non-beta) | `Tool*`, e.g. `ToolTextEditor20250728`, `ToolBash20250124` | `com.anthropic.models.messages` |
| Send tool-use and tool-result blocks (non-beta) | `ToolUseBlockParam`, `ToolResultBlockParam` | `com.anthropic.models.messages` |
| Add a tool (beta) | `BetaTool*` | `com.anthropic.models.beta.messages` |
| Reach the JSON types | `JsonValue`, `JsonField`, `JsonSchemaLocalValidation` | `com.anthropic.core` |

An asterisk stands for a family of class names sharing that beginning.

The first six rows share one package, so a non-beta class that pairs the text editor tool with a cached text block finds `ToolTextEditor20250728`, `TextBlockParam`, `CacheControlEphemeral` and `Model` in the same place. Tools appear twice because each endpoint has its own family: `Tool*` on the non-beta side and `BetaTool*` on the beta side. Pick the family by looking at which client path sends the request. The JSON row stands apart from both message packages, since `JsonValue`, `JsonField` and `JsonSchemaLocalValidation` are under `core` instead of `models`.